**One edit, many repeated failures**

If a harness edits history at turn 3 of a long Claude API conversation and keeps replaying the same `thinking` block, that stale block fails the preserved-thinking prefix check on each request that follows. Tallying entries per request turns one edit into a growing total that tracks conversation length instead of breakage. To report the problem accurately, count each affected conversation once and note the turn at which its thinking first became invalid. That turn is called the first break.